"Does the way we write for customers matter when only coworkers will read it?" a sales manager asks before sending a quick note to her team. The before/after examples in Tribe AI's Brand Voice plugin for Claude Cowork state a key principle on this: "Internal comms can be less polished, but voice attributes still apply."

Voice attributes are the named qualities of a brand's writing, such as Direct, Data-driven and Approachable. The plugin's internal Slack example, written for a fictional company, shows both halves of the principle. Its formality is LOW, with short sentences and a casual "Tag me." It is still Direct, naming the specific guideline changes, and still Data-driven, giving a comparison of 3 weeks against a competitor's 3 months. The manager can therefore relax the polish of her note while keeping her own brand's voice attributes in it.